The longer AWS lists for effort, the setting that trades thoroughness against token use, do not contain everything on the shortest one. Amazon Bedrock's 11-model Messages API list includes a model that is missing from Amazon Bedrock Managed Agents, from Amazon Bedrock (bedrock-runtime) and from both APIs on Claude Platform on AWS. That model is Claude Mythos 5.